**Where's the ID in the response after deleting a Claude Tag domain entry?**

*My cleanup job logs `id` from each response. That should work for deletes too, right?*

Read `bundle_domain_id` instead. A delete in the Claude Tag API (beta, for Claude Enterprise organizations) removes the domain entry, a Bundle's allow or block rule, and hands back its ID in that field. The request looks like this, sent with an Enterprise Admin API key and the Claude Tag API headers:

```
DELETE https://api.anthropic.com/v1/organizations/claude_tag/bundles/{bundle_id}/domains/{domain_id}
```

The field's spelling depends on the SDK language. Java exposes it as `bundleDomainId`, PHP as `bundleDomainID`, and both C# and Go as `BundleDomainID`. The Java and PHP names differ only in the case of the final letter, which is easy to miss when porting the job between them.